**Sign in with your organization** is the Claude Desktop option that Claude for Government users select to sign in with a work account. The agency sets up Claude Desktop, and no separate Claude account is needed. After you select it, Claude shows a pairing code and opens your browser. There you enter your work email, select **Continue**, and sign in the way you always do at your agency. Read and acknowledge the system-use notification, check that the code in the browser matches the one in Claude, and select **Approve**.